# Does tracing change how long Anthropic's API holds content?

The answer depends on the product. Claude Managed Agents keeps the same data retention whether or not you use OpenTelemetry. For Messages API requests, there is an arrangement under which the Claude API holds exported prompts and responses in memory only, up to the moment it hands them to your destination, so the Full content mode remains available. That arrangement is zero data retention, and Managed Agents isn't eligible for it.